**Q: My endpoint is public HTTPS and the `meeting.rtms_started` event is switched on in Zoom Marketplace, but my Zoom media-stream bot still sits there until the webhook wait runs out. I'm a bit stuck. What else could be going on?**

The Zoom plugin's RTMS Bot guide lists three more steps for when `waitForRTMSWebhook()` times out. Confirm that RTMS (Real-Time Media Streams) was actually started, by checking either the Zoom client or the REST API response. If the meeting starts later than expected, increase `webhook_wait_timeout_ms` so that the bot waits longer. Then test webhook delivery by posting to the endpoint yourself:

```bash
curl -X POST YOUR_WEBHOOK_URL
```

Replace `YOUR_WEBHOOK_URL` with the address of your own webhook endpoint.